**Claude Opus 5.5 system prompt in the release notes**

The Claude Opus 5.5 system prompt entry is part of the Claude Platform release notes, at https://platform.claude.com/docs/en/release-notes/system-prompts/claude-opus-5-5. Anthropic uses it to publish the system prompt that Claude Opus 5.5 runs with on two surfaces: claude.ai and the Claude apps. The entry is specific to this one model, whose Claude API ID is `claude-opus-5-5`. Claude Opus 5.5 was released on September 22, 2026, and is now a legacy model that remains available.